The pptx skill in Anthropic's anthropics/skills repository, which guides Claude in making PowerPoint decks, asks for a bold, content-informed color palette instead of a default of generic blue. It offers a test: if the colors would still "work" after being swapped into a completely different presentation, the choices are not specific enough. For balance, one color should dominate with 60-70% of the visual weight, joined by 1-2 supporting tones and one sharp accent. Colors should never be given equal weight.